Genealogy hobbyists upload scans of old ship manifests to a family-history site, and Claude Opus 4.6 sometimes misreads the cramped entries. The developer has been cutting each scan into pieces by hand and guessing which piece holds the right name.

A better fit is to let Claude do the zooming. Giving Claude a crop tool, or an agent skill that serves the same purpose, lets it "zoom" in on the regions of an image that are relevant to the question. Testing has shown consistent uplift on image evaluations when Claude is able to do this. The technique adds to the improved vision that Claude Opus 4.5 and Claude Opus 4.6 already have over previous Claude models. Anthropic provides a recipe for the crop tool at https://platform.claude.com/cookbook/multimodal-crop-tool. With the tool available, Claude can look closer at the rows it needs on each manifest.